Hosted on Anthropic is the Microsoft Foundry hosting option in which an Anthropic-operated service runs inference on Anthropic infrastructure, and it is the only option for Claude Opus 5.6. That model therefore does not fit a deployment that needs Azure hosting or the US Data Zone; for those, choose a model hosted on Azure. Check the data retention requirement of Claude Opus 5.6 before you deploy it.